A Safety data bucket holds a workspace's Sealed Safety Data, meaning the prompts, responses, and model reasoning that are encrypted in Anthropic's format. The bucket lives in your own cloud account, and Enterprise Frontier Safeguards (EFS, in beta) requires one. You select it under **Sealed Safety Data storage** on the workspace's Data retention page. The practice of keeping Sealed Safety Data in such a bucket is known as customer-owned storage.